**Q: After activating Claude Models on Google Cloud (Anthropic managed), do I need to create a workspace before I can do anything? And can I archive whatever placeholder it gives me later?**

You don't need to create one. Setup for Claude Models on Google Cloud (Anthropic managed) creates your Anthropic organization with a single workspace, called the Default Workspace. A workspace is what resources such as files, skills, and batches belong to, and the Default Workspace has its own `wrkspc_` ID that you can set for requests.

It isn't a placeholder you can clear away, though. The Default Workspace can't be archived or renamed. Any further workspaces that you create in the Claude Console under **Settings > Workspaces** can be both renamed and archived.